A trainer deciding what to hand to workshop participants in the AI Fluency for pK-12 Train the Trainer course on Claude Academy should pass along the learner workbook. It is the piece made for the people being trained. The deck and the facilitator guide differ from it in that they are intended for the trainer's own use.